**Pairing session: getting files to a Claude Managed Agent from Ruby**

Two developers are wiring spreadsheet exports into a Managed Agents session, a run of an existing agent inside an environment, using the Ruby SDK's `client.beta` namespace.

**Ines:** I have `orders.csv` on disk. Does the path go straight into the session call?

**Tomas:** Upload it first. The session takes the file ID that the upload returns, plus a `mount_path` that says where the file is mounted.

```ruby
require "pathname"

file = client.beta.files.upload(file: Pathname("orders.csv"))

session = client.beta.sessions.create(
  agent: agent.id,
  environment_id: environment.id,
  async_tools: {type: "enabled"},
  resources: [{type: "file", file_id: file.id, mount_path: "/orders.csv"}]
)
```

**Ines:** Your other script passes a hash to `agent:`. Which one is right?

**Tomas:** Both are accepted. The bare `agent.id` works, and `{type: "agent", id: agent.id, version: agent.version}` names the version too.

**Ines:** The returns export arrives later, after the session has opened.

**Tomas:** Then use the second route. The `resources:` array covers creation time, and `resources.add` attaches an additional file to an open session.

```ruby
returns = client.beta.files.upload(file: Pathname("returns.csv"))
resource = client.beta.sessions.resources.add(
  session.id,
  type: "file",
  file_id: returns.id
)
```

**Ines:** To detach it, I assume the session ID goes first again?

**Tomas:** No, the order changes. `add` and `list` take the session ID positionally. `delete` takes the resource ID in that position, and the session ID becomes a keyword. The resource ID looks like `"sesrsc_01ABC..."`; the file ID is the wrong value there.

```ruby
client.beta.sessions.resources.delete(resource.id, session_id: session.id)
```